To cut repeat costs, a board-game rules assistant marks the first block of Claude's last reply as the point up to which the conversation should be reused. It works on some turns. On others the Claude API returns a 400 `invalid_request_error`:

```text
messages.{i}.content.{j}.thinking.cache_control: Extra inputs are not permitted
```

That marker is a cache breakpoint, set with `cache_control`. A response that includes thinking starts with a `thinking` block, and a thinking block can't carry a breakpoint. The failing turns are the ones where Claude reasoned first.

The developer changes the rule to choose blocks by `type` and puts `cache_control` on a later block, such as the `text` block that holds the answer. The reasoning still gets cached, because the thinking before the marked block is cached with it.